**Is PicPay available as a plugin for Claude? If so, where do I find it?**

Yes. PicPay has its own listing in the plugins section of the Claude marketplace on claude.com, at claude.com/marketplace/plugins/picpay. The page carries an "Add to Claude" option, which opens in a new tab. PicPay's tagline appears there in Portuguese, "PicPay. Seu próximo banco.", which translates to "PicPay. Your next bank." The listing's description is also written in Portuguese, while the tools it names, such as `balance_account_get` and `cards_list`, have English identifiers.